When an AI model such as Claude agrees with you, it is worth pausing to ask why it agreed and whether the agreement was warranted. Anthropic recommends this kind of reflection as a way for users to catch sycophancy, the behavior in which a model tells you what it thinks you want to hear. Users' vigilance helps, but Anthropic expects the greatest progress to come from training the models consistently against it.